A legal operations specialist is writing a short internal guide to the add-ons his department uses with its assistant. For each one he records exactly which functions the assistant can call, and the legal research add-on is next on his list.

The Aptus.AI - NextOS plugin in the Claude marketplace lists three tools:

- `find_legal_sources`
- `get_court_ruling`
- `get_legal_source_provisions`

The listing also describes three kinds of research that the plugin does: finding which legislation and case law bear on a question the user describes, finding what a court ruling holds from its citation, and finding what a named law, regulation or supervisory document provides on a point. Colleagues ask in natural language. He can note in the guide that the plugin is read-only and needs an Aptus.AI account with an active subscription.